**Cloud Run defaults in the Claude apps gateway reference assets**

The Google Cloud reference assets for Claude apps gateway, in `examples/gateway/gcp` of `anthropics/claude-code`, set Cloud Run ingress to `internal` by default and create no load balancer. On those two points they match the manual `gcloud run deploy claude-gateway` command of the example walkthrough, which passes `--ingress=internal`. They differ on how unauthenticated requests get past Cloud Run's invoker IAM check. The manual command disables the check with `--no-invoker-iam-check`, whereas the assets default to granting the `run.invoker` role to `allUsers`.